`/tasks` is the Claude Code command that lists background work. Since version 2.1.285, it folds the background work that Claude Code runs for itself into a single row labeled "System tasks". Those tasks remain available to inspect: pressing Enter on the "System tasks" row shows them.